**`CLAUDE_CODE_USE_BEDROCK`, host credentials and tenant-supplied keys**

Provider variables such as `CLAUDE_CODE_USE_BEDROCK` override even a valid tenant API key, so they must stay out of the container in a Claude Agent SDK deployment where each tenant supplies its own key. Your own credentials should be absent from the container as well, and that includes saved logins and credentials in managed settings. If a proxy adds your key to requests, switch that off for tenant sessions.